An IT administrator at a property management company has a script that creates Zoom accounts for new agents. He wants it to book each agent's welcome call too, and he needs a way to know when an account is ready.

The Zoom plugin for Claude, in the `anthropics/knowledge-work-plugins` repository, treats this as step 2 of its "User and Meeting Creation Chain" guide: waiting for user activation before the meeting is created. It gives three options.

- Option A is polling, which means calling `GET /users/{userId}` repeatedly until the status is `"active"`.
- Option B is listening for the `user.activated` webhook, the event that reports the activation.
- Option C is creating the user with the `autoCreate` action, which auto-activates the user.

With the first two his script waits for a sign that activation has happened. With the third the account is active immediately.